**We want zero manual steps in Claude Tag administration. Will anyone still need the claude.ai interface for Bundle edits?**

Someone may, depending on which Bundles you have. A Bundle is a named set of access, such as repositories, plugins, credentials, and domains, that you attach to Slack channels or workspaces. The Claude Tag API (beta, Claude Enterprise organizations only) can change parts of a Bundle, but some Bundles are ones that the API can't change. Their contents are edited only in claude.ai. Leave a manual path in your process for those, and find out which Bundles fall into that group from the Claude Tag Bundle rules and limits before you automate edits. Deleting a Bundle also happens only in claude.ai.